# From source file to build output in a TypeScript MCP server

The weather server in the Model Context Protocol (MCP) TypeScript quickstart is shaped by two configuration files. One tells the TypeScript compiler what to read and write, and the other describes the resulting package.

`tsconfig.json` sits in the project root:

```json
{
  "compilerOptions": {
    "target": "ES2022",
    "module": "Node16",
    "moduleResolution": "Node16",
    "types": ["node"],
    "outDir": "./build",
    "rootDir": "./src",
    "strict": true,
    "esModuleInterop": true,
    "skipLibCheck": true,
    "forceConsistentCasingInFileNames": true
  },
  "include": ["src/**/*"],
  "exclude": ["node_modules"]
}
```

The compiler takes in everything matching `src/**/*`, skips `node_modules`, and places its output in `./build`. It targets ES2022 and uses `Node16` for both `module` and `moduleResolution`. Four boolean options are switched on: `strict`, `esModuleInterop`, `skipLibCheck` and `forceConsistentCasingInFileNames`.

`package.json` refers to the same output directory in three places. Its `bin` field is `{ "weather": "./build/index.js" }`, its `files` field is `["build"]`, and its build script changes the mode of the compiled entry file to 755 once `tsc` has finished:

```json
"build": "tsc && node -e \"require('fs').chmodSync('build/index.js', '755')\""
```

The file also declares `"type": "module"`.

The code being compiled lives in `src/index.ts`. With TypeScript MCP SDK 2.0.0 or higher, it opens with three `import` statements:

```typescript
import { McpServer } from "@modelcontextprotocol/server";
import { serveStdio } from "@modelcontextprotocol/server/stdio";
import * as z from "zod/v4";
```

`McpServer` comes from the root of the server package and `serveStdio` from its `/stdio` path. The schema library zod is imported as the namespace `z` from `zod/v4`.